**Preflight checklist before switching models or platforms with programmatic tool calling**

Programmatic tool calling lets code written by Claude call your tools from a code execution container. Run through these four checks whenever an application that uses it moves to a different model or hosting platform.

**1. Tool version.** The request has to include the code execution tool at version `code_execution_20260120` or a later one.

**2. Model.** The supported model IDs, grouped by family, are:

| Family | Supported IDs |
|---|---|
| Fable | claude-fable-5-2, claude-fable-5-1, claude-fable-5 |
| Mythos | claude-mythos-5-2, claude-mythos-5-1, claude-mythos-5, claude-mythos-preview |
| Opus | claude-opus-5-6, claude-opus-5-5, claude-opus-5, claude-opus-4-8, claude-opus-4-7, claude-opus-4-6, claude-opus-4-5-20251101 |
| Sonnet | claude-sonnet-5-6, claude-sonnet-5-5, claude-sonnet-5, claude-sonnet-4-6 |
| Haiku | claude-haiku-5-5 |

Passing check 1 does not imply passing check 2. Claude Haiku 4.5 accepts `code_execution_20260120` and later versions of the tool, yet programmatic tool calling is not supported on it.

**3. Capability lookup.** An application that picks its model at run time does not need to send a trial request. The Models API reports a value at `capabilities.code_execution.supported` for a model. Read that value first to learn whether the model supports programmatic tool calling.

**4. Platform.** The feature has stable status on four platforms:

- Claude API
- Claude Platform on AWS
- Claude Models on Google Cloud (Anthropic managed)
- Microsoft Foundry (hosted on Anthropic)

The qualifiers in parentheses are part of the platform names. The Google Cloud entry refers to the Anthropic managed offering, and the Microsoft Foundry entry refers to the offering hosted on Anthropic.